### Teardown commands, and what changes on Argo CD

*Some of our MCP tunnel installs use plain Helm, others Argo CD. The compromised tunnel (Claude Enterprise) is archived. Same shutdown for both?*

Almost. On Helm, run these in order, and only after the Owner has archived the tunnel:

```bash
kubectl delete deployment,replicaset -n mcp-tunnel -l app.kubernetes.io/instance=mcp-tunnel --cascade=orphan
kubectl delete pod -n mcp-tunnel --grace-period=1 \
  -l app.kubernetes.io/instance=mcp-tunnel,app.kubernetes.io/component=gateway
helm uninstall mcp-tunnel -n mcp-tunnel
kubectl -n mcp-tunnel get pods
```

For Argo CD, turn off automated sync before you start, and drop the `helm uninstall` line. Installs made with `kubectl apply` also leave that line out. The commands cut open calls. An install with another install name uses that name in place of `mcp-tunnel`.